Terminal commands succeed, yet the PHP backend of a pottery studio's class-booking assistant reports a credential error on the same Windows PC. The developer signed in with `ant auth login` minutes earlier.

An SDK can look for the saved login profile in a different folder from the `ant` CLI, so it misses the profile or finds an older one. A miss shows up as a 401 or a credential error. On Windows, the PHP SDK before 1.11.0 reads a different folder from `ant`. On Linux and macOS with `XDG_CONFIG_HOME` set, `ant` uses `$XDG_CONFIG_HOME/anthropic`, while the Python, Java, Ruby and PHP SDKs read `~/.config/anthropic/`.

Both cases have the same fix. The developer runs `ant auth status`, copies the path shown as `Config dir`, and sets `ANTHROPIC_CONFIG_DIR` to that path in the environment where the SDK code runs.